A user asks about San Francisco's weather, then five messages later asks about another city. With on-demand tool loading in the Claude API, the `get_weather` tool discovered for the first question is still available for the second, and Claude can call it without repeating the lookup. This works because the result of the original search stays in the message history, and the API turns each pointer it finds there into a complete tool definition. Those pointers are `tool_reference` blocks, produced by the tool search tool.